For an internal reading group, an engineering manager named Jonas wants to credit a piece he read about the scaffolding around Claude agents, and to tell colleagues where to go to try its ideas.

The piece is "Agent Harness Design: 3 Patterns for Harnessing Claude's Intelligence," published April 2, 2026. Lance Martin, a member of technical staff on the Claude Platform team, wrote it. An agent harness is the loop, tools, context management and guardrails that turn a model into a working agent, and the article's three patterns are to use what Claude already knows, ask what you can stop doing, and carefully set boundaries with the harness.

For hands-on use, the article points readers to Anthropic's claude-api skill, which it names as the way to use all the tools and patterns it discusses.